An engineering lead at a fitness startup notices that each teammate investigates broken Android video classes in a different order, and some skip steps. He wants one sequence that everybody follows.

The Video SDK Android 5-Minute Preflight Runbook, in the partner-built Zoom plugin of Anthropic's `anthropics/knowledge-work-plugins` repository, sets out its checks in this order:

1. Confirm the integration surface, meaning a Video SDK custom session flow and not Meeting SDK.
2. Confirm the required credentials.
3. Confirm the lifecycle order.
4. Confirm event and state handling.
5. Confirm cleanup plus upgrade posture.
6. Run the quick probes, which are short tests of joining, media and rejoining.
7. Use the fast decision tree, which maps symptoms to causes.

Five confirmations come first, followed by the probes and the tree. The runbook is meant to be used before deep debugging, so the lead can have the team work through the list before a longer investigation.